**Memo: evaluating Claude Fable 5.2 for our code-audit job**

Our audit job runs on Claude Fable 5.1 and covers more material than one context window holds. I propose a trial of Claude Fable 5.2.

*Evidence.* On Anthropic's internal defect-search benchmark, Fable 5.2 alone beat Fable 5.1 alone on both score and spend. At `high` effort it gained 6.1 points for 21% less; at `medium`, 3.8 points for 37% less; at `low`, 3.6 points for 32% less.

Claude Opus 5.5 is the cheaper rival. Across `low` to `high`, Fable 5.2 alone cost 1.5 to 2.4 times as much as Opus 5.5 alone at `high` and scored 1.6 to 5.9 points above it. It scored 3.2 to 7.5 points higher than with Claude Sonnet 5.5 subagents, at 2.2 to 3.4 times the cost.

*Why we still test.* Those numbers were priced at the list rates of the day, and they move with new models and prices. They also depend on things specific to us: how often work escalates, how neatly tasks divide, and how long transcripts grow.

*Plan.*

1. Take a few tasks from production logs in proportion to real traffic. Give each an outcome check, such as tests passing or a correct row count, and log cost per task next to the score.
2. Run the model tiers across effort levels rather than only at the default, then chart score against spend.
3. Try a multimodel setup only if that chart reveals a gap effort cannot close, and re-run the suite. It has to beat the single model's entire curve.
4. Shadow the winner on a slice of traffic before cutover, and leave the suite running afterward.